**Tuning anti-laziness prompting**

Tuning anti-laziness prompting means scaling back instructions, written for earlier Claude models, that urged more thoroughness or more aggressive tool use. Previous models needed that push. Claude 4.6 models are more proactive, so the same wording might cause them to overtrigger, acting on the instruction more than intended. When migrating, go through the prompt, find the lines that press for extra diligence or heavier reliance on tools, and reduce them.